**Why an old word-count rule overfills the prompt**

A manuscript analysis app checks uploads by word count. Its rule, written for an older Claude model, accepts up to 750,000 words for a 1M-token context window. After a move to a newer model, a 700,000-word book series no longer fits.

The tokenizer, which splits text into tokens, has changed. On the current Claude tokenizer, introduced with Claude Opus 4.7, 1M tokens is roughly 555k words or 2.5M Unicode characters. Models before Claude Opus 4.7 fit about 750k words in the same 1M tokens. The window is equally large in tokens but holds fewer words.

The app should keep separate estimates: about 555k words for models on the current tokenizer and about 750k for models earlier than Claude Opus 4.7. A character check against 2.5M is another option for the current tokenizer. These figures are approximate, so the upload limit should sit somewhat below them.